# Five misreadings of the self-hosted Claude Managed Agents Compose stack

The Docker Compose stack runs self-hosted Claude Managed Agents on one machine for development, not production. Each claim below is false.

**"The `ant` CLI authenticates with my Claude API key."** On this stack, `ant` talks to your own server. Set `ANTHROPIC_BASE_URL` to `http://127.0.0.1:8400` and give `ANTHROPIC_API_KEY` the server API key. Keep both variables out of the terminal that runs `docker compose up`. Compose forwards them to the server, which then calls itself instead of the Claude API.

**"A 404 from `ant apply` means no agent was created."** The command `ant apply --yes quickstart-agent.md` builds an agent from a Markdown file. It first shows a `404` error and warns that it `could not determine the organization and workspace`, and then it creates the agent. That output is expected on your own server.

**"Ctrl+C stops my session."** In the chat view that `ant beta:sessions connect` opens, Ctrl+C only takes you out of the chat. The session keeps running.

**"An empty sandbox list means something crashed."** A sandbox container, where the agent's tools run, exits about a minute after a turn ends. The session's next message starts a new one. When `docker ps --filter label=cma-server.sandbox` shows nothing, ask the agent to run `hostname` with the bash tool and list the containers during its reply.

**"Server settings always go in `compose.config.yaml`."** A stack started with `docker-compose.oidc.yml`, which adds the release's mock sign-in provider, takes its edits in `compose.config.oidc.yaml`. Run `docker compose restart cma-server` after saving. That provider gives an administrator's token to anyone who reaches it, so use it with throwaway data only.